Will Claude commit straight onto the branch everyone shares? That is release manager Noor's question before she lets it change code in the billing service.

For Claude Code's Projects, in public beta on Pro, Max, Ultra, Team, and Enterprise plans, the defaults are specific. A project runs tasks in threads, and a cloud thread is one that runs as a cloud session rather than on your computer. Unless told otherwise, a cloud thread that changes code works on a new branch, started from the repository's default branch. It opens a pull request when you ask for one. It can also open a pull request on its own for a bug fix or another concrete change, so Noor may see one she didn't request. She can change either behavior by saying so in the task or in the project instructions.